**Q: I'm new to Claude Code. I put an MCP server approval in `.claude/settings.local.json`, and that file isn't in git at all. Why is the server still waiting for approval?**

Most likely the folder hasn't been trusted yet. Claude Code does honor approvals for `.mcp.json` servers from an untracked `.claude/settings.local.json`, but it confirms that the file is untracked by running git, and it runs that check only in a trusted folder. In a folder you've never trusted, it holds the file's approvals until you accept the workspace trust dialog, which you do by running `claude` there. This behavior applies from v2.1.207.

Your own configuration home is the exception and needs no wait. That means your home directory, or a directory whose `.claude` you've set as `CLAUDE_CONFIG_DIR`.